Monday morning at a bike-share operator brings a question from the engineering lead: which of the weekend's fleet-rebalancing agent runs cost the most, and who launched them? Nobody kept a log, and nobody had to, because the agents run on Claude Managed Agents (in beta on the Claude API and Claude Platform on AWS).

The Claude Console has a Sessions page at `platform.claude.com/sessions`. It lists every session in the workspace and gives six details for each: status, agent, token usage, cost, creator, and creation time. The lead can use creation time to find the weekend's sessions, compare their costs, and read off the creator. Selecting a session opens it in the session viewer, which shows what the agent did. That viewer is accessible only to Developers and Admins.